**Sign-in fails for one customer only**

Most users connect to Mei's event-ticketing connector without trouble, but new connections from one theater company fail. Months ago, that company's admin added the same server URL as a custom connector and entered a different OAuth client.

When Anthropic holds the client secret for a Claude directory listing, Claude checks three places for new connections and uses the first client it finds:

1. A client that an admin in the user's organization entered for the server's URL
2. The client that the developer entered in the developer portal
3. A client that Anthropic set up for the server's URL

The theater's client is found first. If the organization's or Anthropic's client has a different client ID from the listing's, sign-in fails instead of moving on to the next one, so Mei should compare the admin's client ID with hers.